**Can I view my Compliance Access Key secret again later?**

*I'm about to create a key for the Claude Compliance API. Can I close the dialog and come back for the value when the deployment is ready?*

No. claude.ai shows the full secret a single time, when the key is created. Copy it then and put it straight into your secrets manager, because it will not be displayed again.

You can recognize the value by its prefix: a Compliance Access Key secret begins with `sk-ant-api01-`. That differs from a Console Admin API key (`sk-ant-admin01-...`) and a Claude API key (`sk-ant-api03-...`). Handle it like a production database credential, and keep it out of source control and SIEM forwarder configuration.